Step 2 of the Claude Code Migration Kit, published in the GitHub repository anthropics/code-migration-kit-with-claude-code, is called "Stress-test the rules." It is run with `prompts/03-stress-test.md` and takes place before any fan-out, meaning before translation work is spread across parallel agents. The step has two parts, a bakeoff and a pilot. Both test the rulebook, the document that decides every translation question once, which at this point has never met real code. Amendments that come out of the step are queued for the human, and agents never apply them on their own.